An interceptor test that hand-builds a request can begin failing with `IllegalStateException` after the Claude Java SDK is upgraded for Claude API version `2026-10-21`. A missing base URL causes this: `HttpRequest.builder().build()` now refuses to create a request without one, whereas v2 returned a request with a `null` `baseUrl()`. SDK-built requests are unaffected because they had a base URL all along. Setting one on the builder fixes the failure.

```java
HttpRequest request = HttpRequest.builder()
    .method(HttpMethod.GET)
    .baseUrl("https://api.anthropic.com")
    .build();
```